**Q: I just want to try out session stores in the Claude Agent SDK without setting up a database. Is there something built in?**

Yes. The Claude Agent SDK includes `InMemorySessionStore`, a ready-made implementation of `SessionStore`, the adapter interface that mirrors session transcripts to storage you choose. It is meant for development and testing. TypeScript exports it from `@anthropic-ai/claude-agent-sdk`, and Python exports it from `claude_agent_sdk`:

```typescript
import { InMemorySessionStore } from "@anthropic-ai/claude-agent-sdk";

const store = new InMemorySessionStore();
```

```python
from claude_agent_sdk import InMemorySessionStore

store = InMemorySessionStore()
```

In both languages you create it without arguments, then hand the instance to `query()` through the `sessionStore` option in TypeScript or the `session_store` option in Python.